# How to handle disabled servers and unanswered questions in an Agent SDK application

An Agent SDK application can deal with two MCP (Model Context Protocol) tool errors from Claude Code in its own code and configuration.

## Turn a disabled server back on

When Claude calls a tool on a server that is switched off, the tool doesn't run and Claude receives this text:

```text
MCP server "<name>" is disabled — re-enable it via /mcp to use its tools
```

1. Decide whether the server should be off. If that was intended, there is nothing to fix.
2. In TypeScript, call `toggleMcpServer()` with `enabled` set to `true`.
3. In Python, call `toggle_mcp_server()` with `enabled` set to `True`.

At the Claude Code prompt, the equivalent control is `/mcp`.

## Get a server's question answered in time

Elicitation is the way an MCP server asks for input during a tool call. In non-interactive mode, a call whose time limit expires before the answer arrives produces a result that begins:

```text
MCP server "<name>" tool "<tool>" timed out after <N>s. The server asked the user a question, and no answer came before the time limit.
```

Before v2.1.310, the text stopped at `timed out after <N>s`, with no mention of a question.

The available fixes are these:

1. In a TypeScript application, have the `onElicitation` callback return its answer within the limit.
2. Configure an `Elicitation` hook to answer the server's requests.
3. Lengthen the limit with `timeout` in the server's configuration entry. The unit is milliseconds, so this value allows 10 minutes:

```text
"timeout": 600000
```

4. Move the task to an interactive session and respond to the server's dialog yourself.